**Why would I merge some earlier async results with the new one but throw others away?**

This comes up on the Claude API after you leave a response out of `messages`: the new result shares the last `user` message, which fits one result per call.

A progress update, meaning a later running result with output, gets merged: one block with both outputs and the new result's `status`. Otherwise its output is lost. Phrases like "so far" can remain, since the API tells Claude a late result's `status`.

```json
{
  "type": "tool_result",
  "tool_use_id": "toolu_01",
  "content": "Job 12: 120 of 228 tests done so far. FAILED test_login. Now 200 of 228 done so far.",
  "status": "running"
}
```

A first running result, the call's initial answer, isn't meant for output. Replace it with a final result alone, keeping the job ID.